`compact_before_next_turn()` and `compactBeforeNextTurn()` let you compact at a moment you choose while using the Claude SDK tool runner, the beta helper that automates the tool-calling loop. The first is in the Python package `anthropic` 1.7.0 and later. The second is in the TypeScript package `@anthropic-ai/sdk` 0.127.0 and later. Both need the beta `compact-2026-09-04`, not the `compact-2026-01-12` beta used for server-side compaction.